`guest_tls_ca`, `guest_tls_cert` and `guest_tls_key` are keys in the `[openshell.gateway]` table of an NVIDIA OpenShell gateway config. On OpenShell 0.1.2, a gateway with TLS on and the docker compute driver needed all three in order to start, yet OpenShell's own docker deployment example, `deploy/docker/gateway.toml`, did not mention them. Anthropic's claude-quickstarts openshell-policy project, which reported this, sets the keys in its `stack/openshell/gateway.toml`. It expected `config preflight` to report them when missing and the example to show them for a TLS gateway.